`/ralph-loop` is the command that starts an iterative session in Ralph Loop, a plugin from the Claude plugin marketplace that runs Claude on the same prompt until the task is complete. The command is followed by the prompt in quotation marks and then by options:

```
/ralph-loop "your prompt here" --max-iterations 10 --completion-promise "DONE"
```

In this example, `--max-iterations 10` sets an iteration limit of 10, and `--completion-promise "DONE"` sets the completion promise, the text whose output by Claude ends the loop.